**I'm wary of automating a daily check with Claude Tag. I assume it has to post something every morning, and people will just tune out yet another "all clear" message.**

It doesn't have to post. A Claude Tag routine is a task that Claude runs on a schedule, and your setup message decides what happens when there is nothing to report. End the request with a line such as "If nothing needs attention, post nothing." With that instruction, the routine stays silent on a quiet day. The result is that a post from it always means there is something to look at, so your teammates have a reason to read it when it appears.